Aisha supports a sales team and wants her helpdesk form to file "more Claude usage, please" on a rep's behalf. Meanwhile her review screen crashed on one waiting request that came back without spending figures.

The form can't do it. A spend limit increase request is created when a Claude Enterprise member clicks "request more usage" in claude.ai, and it cannot be created through the Admin API. Reps need to click it themselves.

As for the crash: in the Claude Enterprise Admin API (public beta, Enterprise plans with usage credits enabled), a request with status `pending` awaits admin action. It normally carries a live `spend_summary` showing the member's current effective limit and period-to-date spend. That field may be null if it couldn't be computed, so her screen must check for null before displaying the figures.